# Troubleshooting: `@Claude` gets a notice or silence after the earlier Claude in Slack app

**Symptom.** Your organization used the earlier Claude in Slack app. Someone mentions `@Claude` in a Slack channel and receives a notice, or nothing at all, instead of an answer.

**Likely cause.** Claude Tag, the Claude app that members address in Slack, has a setting called **Claude Tag version**. In a channel where the Legacy version is still in effect, Claude doesn't answer mentions.

**Reading the response.** What the person sees depends on the kind of channel. Claude Tag goes down this list and stops at the first match:

1. A Slack Connect channel, which is shared with another company, gets no reply.
2. A channel shared across workspaces in your Enterprise Grid gets a notice that Claude can't respond there.
3. A channel that includes a guest gets the guest notice, unless the channel's guest setting is **Full access**.
4. Any other channel gets the retirement notice.

Because the order matters, a Slack Connect channel that also has a guest stays silent and doesn't show the guest notice.

**Fix.** In the Claude Tag admin settings, go to **Claude's access > Channels** (`https://claude.ai/admin-settings/claude-tag?access=channels`) and open the channel's page. On its **Advanced** tab, set **Claude Tag version** to **New**.

**After the fix.** Switching to **New** doesn't guarantee an answer everywhere. In guest channels and Slack Connect channels, the guest setting now decides whether Claude responds, so check it if mentions still go unanswered there.

**Related symptom.** A bundle, which admins attach to shape what Claude can reach, has no effect in a channel that is still on Legacy. Bundles apply only where the **New** version answers, so the same version change resolves that complaint.